**Q: What steps does Anthropic's compliance-check skill give for actually responding to a data subject request?**

A: The compliance-check skill in Anthropic's Legal Productivity Plugin, which is not legal advice, lists six steps:

1. Gather all of the requester's personal data across systems.
2. Apply any exemptions and document the basis.
3. Prepare the response, either fulfilling the request or explaining why it cannot be fulfilled in whole or part.
4. If denying in whole or part, cite the specific legal basis for the denial.
5. Inform the requester of their right to lodge a complaint with the supervisory authority.
6. Document the response and retain records of both the request and the response.